**Handing a tunnel stack its secrets yourself**

Supplying the tunnel token and a server certificate as secrets is your job in one of the two authentication options for MCP tunnels (research preview on Claude Platform). You also retrieve that token from the Claude Console once the tunnel exists, and you produce and register the CA certificate by hand. This option is the manual flow, meaning programmatic access was skipped. Helm and Docker Compose deployments both fully support it.